**Which prebuilt workers post their own stop?**

Turning off the work poller's `auto_stop` option (TypeScript: `autoStop`; Go: `AutoStop`) is right when something else posts the stop signal for each work item. In self-hosted Claude Managed Agents (beta) this covers a loop that passes items directly to the SDK worker's per-item method, and a loop that starts a sandbox running a prebuilt worker and moves on. Two prebuilt entry points post the stop themselves as the session's work ends: `EnvironmentWorker`'s `handle_item()` (TypeScript: `handleItem()`; Go: `HandleItem()`) and the CLI command `ant beta:worker run`.